An amateur-astronomy app plans observing nights through the Claude API. Its members pay for accurate plans, so the developer has refused every cost cut out of fear that the plans will get worse.

One group of levers carries no such risk. These "free wins" lower the bill without lowering output quality, and there are five:

- prompt caching
- input-token hygiene, which includes a prompt audit of prompts, skills and tool descriptions
- loop hygiene
- output-token hygiene
- batch processing

They are applied first, ahead of the levers that exchange intelligence for savings (budgets, effort, model choice and multi-model architectures), and caching stays on permanently. One caveat concerns speed: batch processing preserves quality but adds latency, so the developer should weigh it differently for plans prepared in advance and for a member waiting at the telescope.